**Q: I'm new to Claude Code. When I log out in the terminal, what happens if the server doesn't acknowledge that my login was revoked?**

Claude Code 2.1.326, dated November 16, 2026, improved exactly this case for terminal logouts. Both ways of signing out were covered: the `/logout` command inside a session and the subcommand you run from your shell.

```bash
claude auth logout
```

With that release, both began to retry the request that revokes your login. If the server still doesn't confirm the revocation, Claude Code tells you where you can revoke the login yourself. Read the output after logging out, because that message means the revocation was not confirmed and you have a step left to do.